A support ticket lands at a multi-model chat platform: "Our penetration-testing team wants to use Anthropic's Cyber Verification Program while working through your service. Where do we start?" The developer on rotation considers building an intake form and emailing the answers to Anthropic by hand.

Claude Platform already has a route for this request. The ticket's author is an end customer, someone who uses Claude through another company's product, so their Claude API requests arrive under the platform's organization. When an end customer wants to use an Anthropic program, such as the Cyber Verification Program, through your platform, you can send that end customer a link to the Verification Portal. This path belongs to user profiles, the feature that lets Anthropic tell each end customer's traffic apart from the rest.